A ceramics seller handles her shop's brand questions alone and has no idea where to find a lawyer. If she tells the ip-legal plugin (Anthropic's claude-for-legal repository) during its cold-start interview that she is a non-lawyer without regular attorney access, the skill has Claude name the professional regulator's referral service as the fastest starting point. That means the state bar in the US, the SRA or Bar Standards Board in England & Wales, the Law Society in Scotland, Northern Ireland, Ireland, Canada or Australia, or her jurisdiction's equivalent; the script notes many offer free or low-cost initial consultations. For IP specifically, it points to referral lists from the ABA IP section and state IP law associations (US), CIPA/ITMA (UK) and equivalent bodies elsewhere. For small businesses, local law school IP clinics can be a resource for clearance and policy work.